**Querying Sentry events across projects with chosen columns**

When a query must span several Sentry projects and return selected columns, repeat `field` once per column, using values such as `title`, `count()` or `p95(transaction.duration)`. Pick the data with `dataset`: the values are `errors`, `logs`, `profile_functions`, `spans`, `tracemetrics` and `uptime_results`, with `transactions` and `discover` marked legacy. Other parameters are `query`, `project`, `environment`, `sort`, `per_page`, and `statsPeriod` or `start`/`end`. The sentry-api skill in Anthropic's claude-tag-plugins repository identifies this as the API behind the UI's "Discover" / "Explore" feature:

```
GET /api/0/organizations/{org}/events/
```